**Lab exercise: ask Claude Opus 5.6 about a PDF from Java**

In this lab you use the Claude Java SDK to send a train timetable PDF to `claude-opus-5-6`. Assume that `client` is an `AnthropicClient`.

**Task 1. Measure the question.** Count the tokens of your instruction text. Build a `MessageCountTokensParams` (package `com.anthropic.models.messages`) with `.model(...)` and `.addUserMessage(...)`, pass it to `client.messages().countTokens(...)`, and read `.inputTokens()`, which yields a `long`.

**Task 2. Describe the document.** A `DocumentBlockParam` is the content block that holds the PDF. Fill it from base64 data first, then repeat with the other two sources: a URL through `.source(UrlPdfSource.builder().url("https://...").build())`, and a Files API file ID through `.fileSource(id)`.

**Task 3. Send and guard the call.** Put the document and the question in a single user message, and classify any failure.

```java
DocumentBlockParam doc = DocumentBlockParam.builder()
    .source(Base64PdfSource.builder().data(base64String).build())
    .title("Timetable")
    .build();

MessageCreateParams params = MessageCreateParams.builder()
    .model("claude-opus-5-6")
    .maxTokens(16000L)
    .addUserMessageOfContentBlockParams(List.of(
        ContentBlockParam.ofDocument(doc),
        ContentBlockParam.ofText(TextBlockParam.builder().text("Summarize this").build())))
    .build();

try {
    client.messages().create(params);
} catch (AnthropicServiceException e) {
    e.errorType().ifPresent(type -> System.out.println("Error type: " + type));
}
```

**Check your understanding.**

- Can the `.title("Timetable")` line be deleted? Yes, the title is optional.
- Why is `doc` not placed in the list directly? The list holds `ContentBlockParam` items, so the document is wrapped with `ContentBlockParam.ofDocument(...)` and the text with `ContentBlockParam.ofText(...)`.
- Why does the catch block use `.ifPresent`? `errorType()` returns an `Optional<ErrorType>`. Values you might see printed include `RATE_LIMIT_ERROR` and `OVERLOADED_ERROR`.